**Q: Can a company admin stop my personal Claude Code hooks from running? The ones in my own settings file seem dead on my work machine.**

Yes. An organization's administrator can use the `strictPluginOnlyCustomization` managed setting to lock hooks to plugins and managed settings. While that lock is on, the hooks in your own settings files don't run.

The lock also reaches hooks declared in a skill's frontmatter. A skill keeps those hooks only in three cases: it is a plugin skill, it is a bundled skill, or it sits in the managed settings directory. Any other skill, such as one in your project or your personal skills folder, still runs when invoked, but it runs without any of its frontmatter hooks.